A sales operations analyst wants an AI assistant to work with her team's Zoom account through servers that Zoom runs. Down the hall, a backend engineer is staring at a Zoom integration that worked last week and now fails.

The `start` skill of the Zoom plugin for Claude, published in anthropics/knowledge-work-plugins, has a row in its routing table for each of them. A user who wants to use Zoom-hosted MCP for AI workflows is routed to the `setup-zoom-mcp` skill, which fits the analyst's goal. A user who wants to debug a broken integration is routed to the `debug-zoom` skill, the plugin's workflow for triaging broken Zoom integrations, which fits the engineer. Each of them can describe the need at `/start`, the plugin's default entry point, and be sent to the matching skill.